A platform engineer inherits a Go service that emits no telemetry at all. Nobody can tell which requests are slow, and he does not want to hand-write the boilerplate or juggle keys himself.

The Firetiger plugin for Claude Code has a command dedicated to this step:

```
/firetiger:instrument
```

It adds OpenTelemetry instrumentation to projects written in Node.js, Python, Go or Rust, so his Go service is covered. The command uses framework-specific templates, and it provides automatic credential management. His colleague who maintains a Python project and another who works in Rust can run the same command on their code. For a project that also needs its integrations connected and a monitoring agent created, the plugin's `/firetiger:setup` command includes instrumentation as part of its guided flow.